**Nudge at turn 2: how quickly executors complied**

A turn-2 nudge is a user message, sent before the second assistant turn, that reminds an executor model to call the advisor tool. The advisor tool is a beta Messages API feature that lets the executor consult a higher-intelligence model. In Anthropic's tests, most nudged attempts called the advisor right away: 74 percent with Sonnet as executor and 98 percent with Claude Haiku 4.5. These figures describe immediate calls, not task pass rates.